An office manager at a small dental-supply wholesaler suspects she and a colleague both keyed in the same supplier bill, yet the bank feed shows nothing unusual. In Xero that is expected. A bill entered twice sits as two `AUTHORISED` documents, meaning approved and unpaid, and it produces no bank line until one of them is paid. A duplicate scan run on the bank side cannot see the problem at all.

For this reason, Step 4 of the month-end-prep skill in Anthropic's Small Business plugin scans bills and invoices, not bank lines, when the ledger is Xero. Claude compares the documents themselves and presents suspected pairs to the owner exactly as the QuickBooks path of the skill does.